**Denied critical-path removals in Claude Code**

A denied critical-path removal is a dangerous delete, such as `rm -rf ~` or `rm -rf` on your working directory, that Claude Code refused to run. Denials happen, for example, in `dontAsk` mode, in `auto` mode in the Desktop app, or after a countdown prompt expires in the terminal. Wherever the denial occurs, you keep a manual route: read the whole command, then run it in your own shell.